Every time a high school principal asks an AI for help with a newsletter, he wonders whether he will have to explain his tone from scratch again. He would prefer to show his style a single time and be done.

Idiolect, a plugin in the Claude marketplace, works that way according to its listing. The user captures their voice once, supplying a few things that they have actually written. From those pieces, Idiolect builds a portable profile of how that person writes. For the principal, the input could be a few past newsletters that he wrote himself, since the profile is drawn from real writing. The capture is a one-time step, and the listing says it is free. The drafts and rewrites that the Idiolect connector returns afterward are meant to sound like him.